`fdis_`, `fdrl_`, `svac_` and `wrkspc_` are the ID prefixes seen in Claude API Workload Identity Federation (WIF). Each marks a kind of resource:

- `fdis_...` is a federation issuer, the value of a rule's `issuer_id`.
- `fdrl_...` is a federation rule.
- `svac_...` is an Anthropic service account.
- `wrkspc_...` is a workspace.

The organization ID follows another format. `ANTHROPIC_ORGANIZATION_ID` is written as a UUID, in the shape `00000000-0000-0000-0000-000000000000`.